Engineers who regard an AI coding assistant as a stand-in for themselves tend not to give it the right amount of context, in the observation of developer infrastructure lead Scott MacVicar. His company's engineers started out with that expectation, which made education, more than technology, the largest obstacle to adoption. The account appears in Anthropic's customer case study of Stripe and its rollout of Claude Code.